**Hybrid Agent Architectures**

Anthropic's Building Effective AI Agents guide offers a decision framework for choosing an agent architecture. The framework asks how much control a team needs, how complex its problem domain is, what resource constraints apply, and whether deep domain expertise is required. The guide presents the answers as clear starting points. Production systems, it says, often evolve into hybrid architectures, meaning designs that strategically combine multiple patterns. In the guide's view, understanding these combinations "prevents architectural dead ends and enables systematic scaling."

Three common hybrids are named:

1. Hierarchical systems with parallel processing
2. Sequential workflows with dynamic routing
3. Single agents with multi-agent escalation

The first hybrid shows how two simple patterns fit together. A hierarchical system is one in which a supervisor agent directs other agents. A parallel workflow is one in which independent analyses run at the same time. In the combined design, the supervisor delegates to specialist agents, and the specialists coordinate parallel workflows.

Financial risk assessment is the guide's illustration of this arrangement. A supervisor for the assessment might delegate to three specialists: a credit risk agent, a market risk agent and an operational risk agent. Each of them runs parallel analyses within its own domain. The design therefore has two layers, with delegation from supervisor to specialist at the top and parallel analysis inside each specialist's area below it.